Two teammates at a weather data startup both set out to let Claude reach the same forecast host, an hour apart. The second one's request failed with `409`, and he considered removing his colleague's rule so that he could create his own.

Nothing has to be removed. In the Claude Tag API (beta, for Claude Enterprise organizations only), the code `domain_already_exists` on an add request means that the Bundle already holds a domain entry, a rule allowing or blocking hosts, with the same `match` and `action`. That existing entry has the same effect as the one he tried to add, so he should use it. Its ID is in `error.details.domain_id`, which he can record wherever he meant to save the new ID.

This advice applies to adding an entry. The same code on an update means that the updated entry still allows or blocks what it did before.